`find_one_by` resolves Slack's own IDs to a Claude Tag ID in Terraform. It is an argument of the data sources for a single item: `anthropic_beta_claude_tag_slack_channel` finds the `slch_` ID of a channel, and `anthropic_beta_claude_tag_slack_workspace` finds the `slws_` ID of a workspace. For lists, the plural data sources apply instead. `anthropic_beta_claude_tag_slack_channels` returns the channels set up in a workspace, and `anthropic_beta_claude_tag_slack_workspaces` returns your workspaces that are set up. All of them use the beta Claude Tag API, available to Claude Enterprise organizations only.